Lena runs a weather MCP server over Streamable HTTP and would like the requested city to be visible in each request's HTTP headers. So far she has asked every client author to add a custom header by hand.

MCP's SEP-2243 gives her a standard route. A tool can annotate an argument with `x-mcp-header`, which asks a Streamable HTTP client to mirror that argument's value into an `Mcp-Param-*` request header.

To check her annotation, she opens the MCP Inspector's **Tools** tab and selects the tool. A valid annotation produces a "Mirrored request headers (SEP-2243)" section in the detail panel, with an entry such as `city -> Mcp-Param-City`. The Inspector does the mirroring on a modern (2026-07-28) connection. For a reference, `test-servers/configs/xmcpheader-modern-http.json` in the Inspector repository serves `get_weather`, and the Network sidebar shows a call for Boston carrying `mcp-param-city: Boston`.